Microsoft Foundry (hosted on Azure) supports the browser use tool through the Messages API on seven models: Claude Opus 5.5, Claude Opus 5, Claude Opus 4.8, Claude Sonnet 5.6, Claude Sonnet 5.5, Claude Sonnet 5, and Claude Haiku 5.5. The browser use tool gives Claude the ability to navigate, read, and interact with webpages in a browser that your application runs, and a request declares it as `browser_toolset_20260801`.